The Speakers group of the Zoom Events API has five endpoints, and the granular OAuth scopes reference in the partner-built Zoom plugin (Anthropic's knowledge-work-plugins GitHub repository) assigns each its own scope. For every row, the same scope with `:admin` appended is listed too.

| Endpoint | Scope |
|---|---|
| List speakers | `zoom_events:read:list_speakers` |
| Get a speaker | `zoom_events:read:speaker` |
| Create a speaker | `zoom_events:write:speaker` |
| Update a speaker | `zoom_events:update:speaker` |
| Delete a speaker | `zoom_events:delete:speaker` |